**Raised `streamIdleTimeout` to 15 minutes, but Node still cuts off at 5**

*I set `streamIdleTimeout`, the Anthropic TypeScript SDK's limit on how long a started stream may go without data, to 15 minutes. On Node.js, quiet streams still fail around the five-minute mark. Is the option ignored?*

A second limit is in play. On Node.js, `fetch` enforces a 5-minute limit of its own, so going beyond that means raising both. Import `Agent` from undici version 7, give it a matching `bodyTimeout`, and pass it as the `dispatcher` in `fetchOptions`:

```typescript
import Anthropic from "@anthropic-ai/sdk";
import { Agent } from "undici"; // version 7

const client = new Anthropic({
  streamIdleTimeout: 15 * 60 * 1000,
  fetchOptions: { dispatcher: new Agent({ bodyTimeout: 15 * 60 * 1000 }) }
});
```

`streamIdleTimeout` covers the SDK's limit, and `bodyTimeout` covers Node's.